Hana runs the MCP Inspector (v2) in a container and needs two things: a liveness probe for her orchestrator, and a script that calls the backend. She isn't sure which requests need credentials.

The web backend gates only routes under `/api/*`. Each of those requires a bearer token generated per launch, sent in this header:

```
x-mcp-remote-auth: Bearer <token>
```

Her script has to include it on every `/api/*` call. The probe needs no token: `GET /healthz` is open and returns nothing but the following, since it exists for container and orchestrator probes.

```json
{"status":"ok"}
```

The page itself and its static assets are also served without the token. Hana can point the probe at `/healthz` without storing any secret in the orchestrator's health-check settings.